Getting Claude Code to review your changes can mean looking at the current diff, a particular PR by number, a branch, or a file path. Three names lead to the same reviewer: `/code-review` is the command itself, while `/review` and `/ship:review` are aliases for it. For example, `/review 1234` targets pull request 1234. When you want the deep review performed in the cloud, the form to type is `/code-review ultra`.